`withApiKey` is the static method on `Bedrock\Client`, in Anthropic's PHP SDK, that accepts a bearer token as its first argument and an AWS region as its second. The client it returns authenticates to Amazon Bedrock's `bedrock-runtime` endpoint with that token instead of AWS credentials. Import the namespace with `use Anthropic\Bedrock;` first, then send requests to Claude through `$client->messages->create(...)`.

```php
<?php

use Anthropic\Bedrock;

$client = Bedrock\Client::withApiKey('your-bearer-token', 'us-west-2');
```